**Firecrawl: turning websites into model-ready data in Claude Code**

Firecrawl is a plugin listed in the Claude plugin marketplace. It brings web scraping, crawling and search directly into Claude Code. Scraping means extracting the content of a web page, and crawling extends that extraction across an entire site. According to the plugin's listing, Firecrawl turns any website into clean, LLM-ready markdown or structured data. LLM stands for large language model, so "LLM-ready" describes output prepared for such a model to read.

Markdown is one of several forms that results can take. The Firecrawl plugin can return:

- markdown
- HTML
- screenshots
- links
- structured data matching a custom schema

A schema is a description of the shape that data should have, such as the fields it contains. With a custom schema, the extracted data follows a shape that the user chooses.

The plugin also includes an AI agent for autonomous multi-source data gathering, which is run with this command:

```
/firecrawl:agent
```

The agent starts from a description instead of an address. A user states in plain language what data is needed, and the agent finds, navigates and extracts it across multiple websites, with no URLs required. "Multi-source" refers to this drawing on several websites, and "autonomous" refers to the agent doing the finding and navigating on its own.